**On my MacBook I set `workdir="~/workspace"` for a self-hosted Claude Managed Agents SDK worker. Anything wrong with that?**

The tilde is the problem: the SDK doesn't expand `~`. Pass the full path instead.

Choosing `~/workspace` was correct, because the macOS root volume is read-only and `mkdir` can't create `/workspace` there. Create the directory, then print its full path:

```bash
mkdir ~/workspace
echo ~/workspace
```

Put the printed path wherever you would otherwise write `/workspace`. One rule applies on every host in the Managed Agents beta: the working directory has to exist before the worker starts. On a new host, create it first and give the worker's user write access.